Ravi's Python agent works whenever he starts it from his terminal. Once he registers it with a service manager to run overnight, it crashes with `CLINotFoundError`, and clicking Run in his IDE gives the same failure.

The Python Claude Agent SDK launches the Claude Code CLI as a subprocess, and without `cli_path` it finds the `claude` executable through `PATH` and common install locations. Processes started outside the shell, such as from an IDE or a service manager, often receive a different `PATH` than the terminal does. Success at his prompt therefore says little about the service.

The check that matters is running this command in the same environment as the application:

```
claude --version
```

If it fails there, that environment's `PATH` doesn't reach `claude`. Ravi can also name the executable directly with `ClaudeAgentOptions(cli_path=...)`.